# Decision guide: is this account significant for SOX 404 scoping?

This guide follows the audit-support skill in the finance plugin of Anthropic's knowledge-work-plugins repository. Scoping is the point in a SOX 404 assessment where significant accounts are identified.

**Begin with the definition.** Ask whether the likelihood is more than remote that the account could hold a misstatement that is material, either by itself or in aggregate. If it is, the skill treats the account as significant.

**Check the three quantitative factors.**
- Does the balance exceed the materiality threshold? The skill says this threshold is typically 3-5% of a key benchmark.
- Is transaction volume high? High volume increases the risk of error.
- Is the account subject to significant estimates or judgment?

**Check the five qualitative factors.**
- Does the account involve complex accounting, such as revenue recognition, derivatives or pensions?
- Is it susceptible to fraud? The skill's examples are cash, revenue and related-party transactions.
- Has it had prior misstatements or audit adjustments?
- Does it involve significant management judgment or estimates?
- Is it a new account, or has its process changed significantly?

Estimates and judgment appear on both lists, and revenue appears under both complexity and fraud.

**Send the result for review.** The skill does not give audit or legal advice, and it says testing workpapers and assessments should all be reviewed by qualified financial professionals. It describes "significance" and "materiality" as concepts that depend on context and are ultimately assessed by auditors. Its role is to assist professionals in creating and evaluating effective internal controls and audit documentation.